**I'm nervous about archiving an old Cowork project. I figured it would wipe the folder on my computer along with it.**

It won't. When you archive a classic project in Claude Cowork, any related files or folders stored on your computer are not affected. If the project used a local folder of reports as its context, that folder and its contents remain as they were.

What changes is the interface. Archiving removes the project's metadata from the UI, but that metadata is not removed locally either.